Claude-made home screen widgets in Claude for Android (in beta for Pro, Max, and Ultra) can lose their entries when you switch to another Claude account or organization. This happens when the widget uses a connected app, also called a connector, or a scheduled task, which Claude sets up for content such as a morning digest. The erased data is what you entered yourself, such as counts and lists, and it was stored only on that device.